**Q: How should we handle the EFS eligibility list operationally? Fetch it per customer, cache it, who gets to see it?**

Treat it as a versioned, confidential file. Anthropic's Enterprise Frontier Safeguards (EFS) eligibility list comes in versions, and onboarding calls for the newest. Download each version a single time and store its ID, so there's no fetch per customer.

You get access after you're approved and have accepted the EFS terms. As for who sees it, the list is confidential under your Agreement with Anthropic. Use it solely to check eligibility, and share it only with people inside your organization who need it for that work.